**Q: Trustfull connector plus our own custom risk model: can Claude apply our rules?**

It can, provided the custom risk model is configured. Trustfull is a fraud intelligence platform that draws signals from phone numbers, email addresses and IP addresses, and its connector brings those results into Claude. Trustfull's listing on the Claude marketplace says that where a custom risk model has been configured, Claude can retrieve that model's rules and apply them to Trustfull results. What comes back is an assessment of the risk together with an indication of which rules were triggered, so you see both the conclusion and the specific rules that fired.